Mei-Ling, a release engineer, notices that when Claude works in her repository's GitHub workflow, most of the project's past commits appear to be missing. She wants the whole history available for the run.

Claude Code Action, the GitHub action that runs Claude on pull requests and issues, uses shallow clones for performance. A shallow clone fetches only the most recent commits. For PRs the action uses `--depth=20`, the last 20 commits. For new branches it uses `--depth=1`, a single commit.

Full history can be configured in the workflow's `actions/checkout` step, before Claude is called. The action's FAQ gives this example:

```
- uses: actions/checkout@v6
  depth: 0 # will fetch full repo history
```

Mei-Ling needs to make sure that this checkout step comes ahead of the step that calls Claude in her workflow file.